Commands that start with a long `sleep` were handled differently from version 0.3.349 of the Claude Agent SDK for TypeScript, in two ways. They began to run, where earlier they were blocked. On reaching their timeout they began to move to the background, where earlier they were stopped, so a timeout no longer ends such a command.